Hana manages a tutoring product whose model tests contain several thousand math questions. She can read the scoring code in a sitting, but the questions themselves would take far longer, and she wonders how anyone checks that many for quality.

Anthropic's eval-audit-and-sweep skill, from the anthropics/cwc-workshops repository, draws the same distinction. An eval's harness and grader are code that can be read end to end, while its task set may hold hundreds or thousands of items that cannot. The skill's audit guide therefore tells Claude not to try reading every task inline and to work in three tiers. Tier 1 runs programmatic checks over the full set. Tier 2 draws a stratified sample for a close read. Tier 3, meant for sets beyond a few hundred items like Hana's, uses a per-task LLM auditor, with one isolated model call for each task.